**`created_by` and `session_actor` on a memory version (Amazon Bedrock)**

`created_by` identifies who made the change recorded by a memory version, one entry in a memory's history in the beta Claude API on Amazon Bedrock. In the example response of the Redact a Memory Version endpoint, `created_by` has `type` set to `"session_actor"` and carries `session_id` (`sesn_...`), `session_thread_id` (`sthr_...`), and `tool_use_id` (`sevt_...`).

```json
"created_by": {
  "session_id": "sesn_011CZkZAtmR3yMPDzynEDxu7",
  "session_thread_id": "sthr_011CZkZVWa6oJjw1rgXZpnBt",
  "tool_use_id": "sevt_011CZkZHLu7fYzm1hXNPeRjv",
  "type": "session_actor"
}
```